**Keeping a file such as `.env` out of Claude Code's JetBrains context**

Every prompt sent while Claude Code is connected to a JetBrains IDE carries two extras: whatever is selected in the editor and the active file's path. The transcript marks this with `⧉ Selected N lines from <file>`. A sensitive file like `.env` could be shared this way if it is open or selected. The exclusion mechanism is a `Read` deny rule for the file's path, though its effect on selected text and the open-file notice is best-effort.